**What are the moving parts of a hand-written Claude tool loop in Go?**

A manual tool use loop in the Anthropic Go SDK has four jobs. You define tools with `ToolParam`, check the response's `StopReason`, execute the requested tools in your own code, and feed `tool_result` blocks back to the model. A definition uses a map for its schema and is wrapped in `ToolUnionParam`:

```go
addTool := anthropic.ToolParam{
    Name:        "add",
    Description: anthropic.String("Add two integers"),
    InputSchema: anthropic.ToolInputSchemaParam{
        Properties: map[string]any{
            "a": map[string]any{"type": "integer"},
            "b": map[string]any{"type": "integer"},
        },
    },
}
tools := []anthropic.ToolUnionParam{{OfTool: &addTool}}
```

Each pass calls `client.Messages.New` with the messages and tools. Append `resp.ToParam()` to the history before processing tool calls, so the assistant's response is recorded first.